**A missing response after a budget is exceeded**

When a Claude Agent SDK call fails by going over its budget, the token counts in the result's `usage` field are incomplete: the response that pushed spending past the limit is not in them. To see the spend with that response counted, an application should switch to `total_cost_usd` or to `modelUsage` (`model_usage` in the Python SDK), keeping in mind that SDK cost figures are estimates. The result that behaves this way can be recognized by its error subtype, `error_max_budget_usd`.